Stage 4 of canva-creator, the campaign skill in Anthropic's small-business plugin, is copy drafting. Each social row of the posting calendar (Instagram, Facebook, X or LinkedIn) receives a caption, and each email row receives a full email. Both appear inline beneath their row. The stage ends at Checkpoint 3, which asks: "Any captions or emails to rewrite? Flag the date and what to change." Claude iterates until the owner approves.